A genealogy hobby site is designing a database table for the web pages that its research assistant finds. The developer made every column mandatory, and the very first insert failed on a missing value.

The table should follow the shape of a `web_search_result`, the entry type inside the `web_search_tool_result` block that Claude's web search tool produces in a Messages API stream. Anthropic's example on Claude Opus 5.6 contains this entry, with the long string shortened:

```json
{"type":"web_search_result","title":"Weather in New York City in May 2025 (New York) - detailed Weather Forecast for a month","url":"https://world-weather.info/forecast/usa/new_york/may-2025/","encrypted_content":"Ev0DCioIAxgCIiQ3NmU4ZmI4OC1k...","page_age":null}
```

Besides `type`, there are four fields: the page's `title`, its `url`, an `encrypted_content` string and `page_age`. Since `page_age` is `null` in this entry, its column has to accept empty values. `title` and `url` are enough to display a link.